Product-usage telemetry in the Claude Science desktop app consisted of event counts and timings sent to Anthropic; it didn't include conversation content. The app had no in-app setting for this telemetry. Consent was covered by the organization's acceptance of Anthropic's commercial terms. The standalone desktop app has closed, and Claude Science is now in Claude.